**Matching the class to the Amazon endpoint**

An esports league posts match recaps written by Claude through Amazon Bedrock. Its older job uses the `InvokeModel` API, and a new service is set to use the `bedrock-mantle` endpoint. The developer wonders whether she needs two dependencies, or whether one class covers both.

She needs one dependency and two classes. Bedrock support in the Anthropic TypeScript SDK comes from a single package:

```bash
npm install @anthropic-ai/bedrock-sdk
```

The endpoint determines which of its clients to use:

- **`AnthropicBedrockMantle`** goes with the `bedrock-mantle` endpoint.
- **`AnthropicBedrock`** goes with the `InvokeModel` API on the `bedrock-runtime` endpoint.

The older recap job therefore takes `AnthropicBedrock`, and the new service takes `AnthropicBedrockMantle`. Claude Platform on AWS is a separate platform with its own package, `@anthropic-ai/aws-sdk`, available in beta.